**`input_tokens` as the count after the last breakpoint (Claude prompt caching)**

`input_tokens`, a usage field in Claude Messages API responses, reports the tokens that come after the final cache breakpoint when prompt caching is in use. A breakpoint is a `cache_control` marker. In the four-breakpoint pattern (tools, instructions, RAG documents, conversation history), the last marker is on the final user message, which leaves almost nothing behind it. The field is therefore near 0 on the first request and on subsequent requests alike.